A retailer's inventory service is written in Java. Its developer watched the Python team hand the Anthropic client a function that fetches a SPIRE identity token, and now cannot find the equivalent option.

There is none: the Anthropic Java SDK doesn't accept a token provider for Workload Identity Federation. A Java workload supplies its JWT-SVID, the signed SPIFFE identity token, through a file. Run spiffe-helper, the sidecar that fetches the token from the SPIRE Agent, writes it to a file, and refetches it before expiry. Then point the application at that path:

```bash
ANTHROPIC_IDENTITY_TOKEN_FILE=/var/run/secrets/anthropic.com/token
```

Also set `ANTHROPIC_FEDERATION_RULE_ID`, `ANTHROPIC_ORGANIZATION_ID`, `ANTHROPIC_SERVICE_ACCOUNT_ID`, and `ANTHROPIC_WORKSPACE_ID`. The SDK reads the file on every token exchange, so it picks up the most recently rotated token.